With an agent, an environment and a vault holding the GitHub MCP credential already created, one PHP call opens a Claude Managed Agents (beta) session that has a repository mounted. Build a `github_repository` entry with its `url`, `mount_path` and `authorization_token`, then hand it over in `resources` alongside the three IDs. The Anthropic PHP SDK method is `$client->beta->sessions->create`:

```php
$backend = [
    'type' => 'github_repository',
    'url' => 'https://github.com/org/backend',
    'mount_path' => '/workspace/backend',
    'authorization_token' => 'ghp_your_github_token',
];
$session = $client->beta->sessions->create(
    agent: $agent->id,
    environmentID: $environment->id,
    asyncTools: ['type' => 'enabled'],
    vaultIDs: [$vault->id],
    resources: [$backend],
);
```